**Q: I only care about one callback in a Zoom Meeting SDK event listener, so I figured I can override that method and skip the rest. Fine, right?**

That won't compile. The SDK's event listener interfaces contain many pure virtual methods, which are methods a C++ subclass has to define before it can be instantiated. The Zoom plugin's Meeting SDK Linux reference (anthropics/knowledge-work-plugins) says to implement all of them, or you will get "invalid new-expression of abstract class type" errors. Empty bodies are enough for the callbacks you don't use, as in these lines from its `IAuthServiceEvent` listener:

```cpp
void onLogout() override {}
void onZoomIdentityExpired() override {}
void onZoomAuthIdentityExpired() override {}
```

Look in the SDK header for the complete interface definition so that you know every method to cover.